A developer's app displays nothing when it asks the server for a report, and he cannot tell whether his client code or the server is at fault. So far he has been adding print statements on both sides.

The MCP Inspector offers a direct look at what the server returns. It has a Resources tab for reading a server's resources, the data that an MCP (Model Context Protocol) server exposes for inclusion in prompts. In the Claude Academy example, reading `docs://documents/report.pdf` in that tab returns the mimeType "text/plain" and the report text.

He opens the Resources tab, reads the URI of his own report, and looks at both parts of the reply. The text shows what the server is sending, and the mimeType tells him how his client should treat it: plain text is returned as-is, while `application/json` needs parsing.